**The self-hosted worker on Claude Platform on AWS**

The worker is the developer-run component that executes an agent's tools in a `self_hosted` Claude Managed Agents environment. On Claude Platform on AWS it differs in how it authenticates: it uses IAM, where a worker would otherwise use an environment key. A limitation applies on that platform too, namely that sessions there are unable to attach memory stores. Both points are specific to Claude Platform on AWS and should be checked when planning a self-hosted setup on it.